# Design note: accepting identity provider-issued assertions in a Claude connector

**Context.** Our connector will support Enterprise Managed Auth, which is available on Claude Team and Enterprise plans. This note covers one kind of identity assertion: a signed JSON Web Token (JWT) that the customer's identity provider issues and signs under its own issuer URL. The provider issues it for a user who signed in to Claude through the organization's single sign-on (SSO).

**References.** We follow the MCP enterprise managed authorization extension, which defines the flow. The assertion is based on the Identity Assertion JWT Authorization Grant, abbreviated ID-JAG.

**Decision 1: validation lives in the authorization server.** Claude presents the assertion there, and our authorization server returns an access token once the assertion passes validation. Our MCP server goes on receiving the kind of bearer token that the interactive OAuth flow produces.

**Decision 2: keys come from discovery.** For each registered issuer we get the signing keys through that issuer's discovery document.

**Decision 3: one validation path.** The same checks run for every issuer, with no branches for particular providers. These assertions work with Okta today, but the design targets any identity provider.

**Decision 4: neutral wording in the product.** No provider's name appears in a setting name or an error message.

**Decision 5: layout of the setup documentation.** The general steps open the guide, and a short section for each provider follows them.